**Q: New to Claude Code here. I'm bad at naming sessions. Do I have to think up a name every time I use `/rename`?**

You don't. Claude Code 2.1.41 improved `/rename` so that, when you call it without arguments, it auto-generates a session name from the conversation context:

```
/rename
```

A later release, Claude Code 2.1.47, added a second behavior: by default, `/rename` also updates the title of the terminal tab (anthropics/claude-code#25789). On 2.1.47, then, running the bare command gives the session a generated name and updates the tab title as well.